Two image problems trouble Yusuf, who automates a CAD workstation with a very high-resolution monitor. Full-size captures get rejected, and after he shrinks them, the close-up views he crops out of the small copy are too blurry to read dimensions from.

Both come down to how his driver for the beta computer toolset (`computer_toolset_20260801`) in the Anthropic Python SDK handles images. The SDK never resizes an image, and the API rejects one that is over the model's image limits. Scaling a `screenshot` to fit is his driver's work, and the capture size should stay fixed for the session.

The `zoom` tool needs a different source image. Yusuf should capture the requested region at display resolution, not crop it from the scaled screenshot. He returns that capture as a `BetaScreenshotResult`, and it has to fit within the same image limits.